The written-consent skill in the corporate-legal plugin of Anthropic's claude-for-legal repository begins by loading context from the user's practice profile. It reads the `## Board & Secretary` part of this file:

```
~/.claude/plugins/config/claude-for-legal/corporate-legal/CLAUDE.md
```

Five items come from there: the location of the consents repository, the house resolution language, the state of incorporation (used for notice requirements), the board composition (used for the signatory list), and the scope of written consents together with any limits on them.